A county library is putting its old newspaper archive online and wants a one-paragraph abstract for each article. The developer's Ruby draft loops over the articles and waits for Claude's reply to each, although nobody needs the abstracts right away.

Message Batches in the Claude Ruby SDK fit this work: many requests go in together, and the answers are collected later, with a batch taking up to 24 hours. There are three steps: submit, check the status until it is `:ended`, and read the entries.

```ruby
# 1. submit; each request is a hash with custom_id and params
batch = client.messages.batches.create(requests: requests)

# 2. wait
sleep 60 until client.messages.batches.retrieve(batch.id).processing_status == :ended

# 3. read
client.messages.batches.results_streaming(batch.id).each do |entry|
  puts "[#{entry.custom_id}] #{entry.result.type}"
end
```

The status is a Symbol, so `"ended"` would never match. Results come in any order, and `custom_id` ties each abstract to its article.